**Q: Why does the Claude Managed Agents toolset have a number stuck on the end? And could the tools change under me after I ship?**

The `_20260401` in `agent_toolset_20260401` is the version. The prebuilt toolset is a versioned, static resource, so a given version is fixed. When the underlying tools change, a new toolset version is created.

For you, that means the identifier in the agent's configuration tells you exactly which tools you are getting. An agent that names `agent_toolset_20260401` refers to that specific version, and changed tools arrive under a different toolset version. Write the type string out in full, suffix included.